"Submitted on behalf of a third-party: [named here]" is the wording that has to appear on work a contributor did not originally create when that work is submitted to Anthropic, PBC, the owner and manager of the Claude for Financial Advisors project. The marking must be conspicuous. This requirement is set by Section 7, headed "Third-Party Work," of version 2.2 of the project's Individual Contributor License Agreement.